**`claudeCode.promptSuggestions` and the first-run theme in Claude Code 2.1.326**

`claudeCode.promptSuggestions` is a setting for Claude Code in VS Code that turns prompt suggestions off. Anthropic added it in version 2.1.326. That version also changed Claude Code's first-run setup, where the preselected theme is now "Auto (match terminal)" instead of Dark mode, which had been the preselected choice before.